**Q: Hi! First time embedding Zoom meetings in a website. When I try to join, I get "Signature is invalid" with the number 3712. What could be wrong with my signature?**

For Error 3712 in the Zoom Meeting SDK for Web, the Zoom plugin's troubleshooting guide in Anthropic's knowledge-work-plugins repository lists four causes:

1. **A wrong SDK Secret.** Verify it in Zoom Marketplace > App > App Credentials.
2. **An expired signature.** The default expiration is 2 hours, so regenerate the signature if it has lapsed.
3. **A missing appKey prefix.** This applies to SDK v5.0.0 and later, where the signature takes the form `"appKey:sdkKey.eyJhbGc..."`.
4. **The wrong signing algorithm.** The signature must be signed with HS256.